Code that pulls down a given version of a Claude Agent Skill cannot perform that step on Microsoft Foundry. Foundry does run Skills through the Messages API on Hosted on Anthropic deployments, but it leaves out the call that such code needs. The unsupported call is the skill version download endpoint:

```
GET /v1/skills/{skill_id}/versions/{version}/content
```